**How to move Claude apps gateway policies from `cli` to `code`**

A managed policy in `gateway.yaml` holds its Claude Code settings under one of two keys. `cli` is the legacy key and `code` is the recommended one, and their contents are identical. Both are enforced in the terminal, the VS Code and JetBrains extensions, and the Agent SDK. The reason to migrate is that `code` can cover Claude Desktop's Code tab as well.

1. **Upgrade the gateway.** `code` requires Claude Code v2.1.296 or later on the gateway server. Finish upgrading all replicas before touching the file, because an earlier gateway refuses to start when it finds the key.
2. **Prepare users' machines.** They need setup before `code` settings apply in the Code tab. Tell users that web search turns off in Claude Desktop.
3. **Rename every block at once.** A file that mixes `code` with `cli`, or with the older spelling `settings`, stops the gateway at boot, so a policy-by-policy migration doesn't work.
4. **Remove `serve_to_desktop` in that same edit.** `serve_to_desktop: true` is a legacy way to offer `cli` settings to the Code tab, and it does nothing when Claude Desktop connects through `bootstrapUrl`. Delete any line with that key.
5. **Give the policy a `desktop` key.** Without it, the `code` settings don't apply in the Code tab. An empty value is shown here:

```yaml
managed:
  policies:
    - match: {}
      code:
        permissions: { deny: ["Read(./.env)"] }
      desktop: {}
```

6. **Plan the rollback.** To return the gateway to a version earlier than v2.1.296, change `code` back to `cli` before you downgrade.

After the switch, apply any instruction that names the `cli` block to your `code` block.